An agency sells a museum audio-tour scripting tool. Its first customer's build runs on the Claude API and emails a curator whenever the agent stops for feedback. The second customer wants the build on Claude Platform on AWS, and the lead developer is sketching a scheduled status checker in case the alerts can't come along.

The checker isn't needed for availability reasons. The alerts rely on webhooks in Claude Managed Agents, which notify an endpoint of major state changes without polling, and two platforms support them:

| Platform | Status |
| --- | --- |
| Claude API | Beta |
| Claude Platform on AWS | Beta |

Neither customer gets a generally available version, since both platforms carry beta status, and the required beta header is `managed-agents-2026-04-01`. One caution applies to the design itself: webhooks aren't a durable log, so observing every transition means reconciling by listing or fetching the resource through the API.